**Troubleshooting: noisy grader results on a Managed Agents outcome**

*Symptom.* A Claude Managed Agents session (beta) has an outcome, meaning a defined target result that the agent iterates toward, and the evaluations seem erratic or unhelpful.

*Background.* Evaluation is done by a grader that the harness provisions automatically when the outcome is defined. It compares the artifact with the rubric, the required markdown document of scoring criteria. Its context window is separate from the main agent's, so that the agent's implementation choices do not sway it.

*Likely cause.* The rubric is vague. Every criterion is scored independently, and a line such as "The data looks good" gives the grader nothing definite to check, which produces noisy evaluations. The noise matters beyond the verdict: the grader's explanation of which criteria passed or failed goes back to the agent as the feedback for its next iteration.

*Fix.* Rewrite each line as an explicit, gradeable statement. "The CSV contains a price column with numeric values" is one that can be checked. Grouping such lines under headings gives a rubric like this:

```markdown
## Cost Structure
- COGS and operating expenses are modeled separately

## Terminal Value
- Uses either perpetuity growth or exit multiple method (stated which)
- Terminal growth rate does not exceed long-term GDP growth
```

*If the criteria are hard to name.* Find an artifact already known to be good, give it to Claude, and ask for an analysis of what makes that content good. Convert the analysis into rubric lines. Starting from an example this way often yields better results than drafting criteria with no example.